**I'm new to this and can't picture the output. What does the context that Claude writes for a chunk actually look like?**

In contextual retrieval, Claude reads a chunk alongside its source document and writes a brief note placing the chunk within the whole. Suppose the chunk is the software engineering section of a report and it refers to a 2023 incident. Claude might produce something like: "This section is from a larger report about a cross-discipline group. It includes mention of INC-2023-04-011, which is also mentioned in the Cybersecurity Analysis section." The note does two jobs here. It says what kind of document the chunk came from, and it points out that the incident ID appears in another section too. That text is then combined with the chunk before indexing.